**Moving, copying and deleting files without a prompt**

When Claude Code makes a directory with `mkdir`, copies with `cp`, renames with `mv`, creates a file with `touch`, rewrites text with `sed`, or removes something with `rm` or `rmdir`, and no permission prompt appears, the local session may be in `acceptEdits` mode. That mode lets these commands through only when their paths sit inside the working directory or `additionalDirectories`. Two cases can interrupt anyway: writes to protected paths, and `rm` or `rmdir` calls recognized as critical-path removals.